**What permission does my API key need to sign members out in our Claude Enterprise org?**

It needs the `write:members` scope. In a Claude Enterprise organization, an API key that calls the Claude API's Sign Out User endpoint (`POST /v1/organizations/users/{user_id}/sign_out`) without that scope gets `403`.

The scope isn't the only requirement. The endpoint is in beta, so the beta must be enabled for your organization and each request must send `anthropic-beta: admin-user-sign-out-2026-10-08`. Even a key with `write:members` cannot sign out the organization's primary owner or the user the key belongs to, and both of those attempts return `400`.